**Rate limit messages and per-turn usage (Python Agent SDK 0.1.49)**

Usage data for each turn was kept on the assistant's message starting with version 0.1.49 of the Claude Agent SDK for Python, in the `usage` field of `AssistantMessage`. Code that needed to recognize rate limit events also benefited from that release, since such events received a typed message whose name is `RateLimitEvent`.